**`tasks/input_response`: why the method was proposed**

`tasks/input_response` is the method that Model Context Protocol proposal SEP-2322 (Multi Round-Trip Requests, created 2026-02-03) proposed for sending an `InputResponses` object to a Task that is waiting for input. The server's `InputRequests` object arrives as the reply to `tasks/result`, so that request and reply have the same JSON-RPC `id`. The client's answer is a new client request with a new JSON-RPC `id`, and it therefore needs a method name of its own. SEP-2322 is preserved at Final status as a historical record, and the current MCP specification is the authority on requirements.